A robotics firm's chargeback script attributes Claude spend to engineers and CI service accounts, and it parses text labels on cost lines to learn the model. It targets the legacy Usage and Cost API and is being ported.

In the Usage and Cost Analytics API (in beta), the identity behind a request is called an actor, and several names change:

- `account_ids[]` and `service_account_ids[]` become `actor_ids[]`, with the same tagged IDs.
- `group_by[]=account_id` and `group_by[]=service_account_id` become `group_by[]=actor` or `actor_type`. The script reads `actor.user_id` or `actor.service_account_id`.
- `context_window[]` becomes `context_windows[]`.

The label parsing can be deleted. The cost report's `group_by[]=description` and its `description` string no longer exist. Structured dimensions replace them: `model`, `cost_type`, `token_type`, `context_window`, `service_tier`, `inference_geo`, and `speed`. All seven fit in one request.